**`/schedule` and its login requirement**

`/schedule` is the Claude Code CLI command for creating and managing cloud scheduled tasks, a research preview feature. It needs a claude.ai subscription login. The command is unavailable if you authenticate with a Console API key, with an Anthropic profile or federation credential, or through a cloud provider such as Amazon Bedrock, Google Cloud's Agent Platform, or Microsoft Foundry. Submitting it while any of its requirements is unmet produces either `Unknown command: /schedule` or a message that explains why the command can't be used.